**Q: Revenue at my shop went up and I honestly can't tell why. I'd also love to know whether I'm doing well compared with other businesses like mine. Would the QuickBooks plugin in Claude help with either question?**

It addresses both. For the first, the Intuit QuickBooks Plugin for Claude can break down your sales by customer or by product, which shows what is driving revenue. For the second, it can benchmark your results against similar businesses, with the comparison drawn from your industry and your region. The sales breakdown looks inside your own QuickBooks Online numbers, while the benchmark sets those results beside comparable businesses.